`GET /v1/organizations/analytics/usage` is the Usage and Cost Analytics API endpoint that returns a token profile, meaning a breakdown of a Claude Platform organization's token use. For cost profiling, call it with these parameters:

```
GET /v1/organizations/analytics/usage
  group_by[]=model
  time_bucket_width=1d
  starting_at=<a UTC midnight>
  ending_at=<a UTC midnight>
  limit=1000
```

Both ends of the range fall on UTC midnights. Leaving out `time_bucket_width` changes the result to one row per model covering the whole range.